**Q: I'm sending a progress update (a late result that's still `status: "running"`) along with my answer to Claude's `wait` call. Is that "no news" or "a result arrived"?**

It's `A result arrived.` For async tools on the Claude Messages API, Anthropic recommends choosing the wait answer's `content` by what its message holds:

| The message | `content` |
| --- | --- |
| Has a late result, running or final | `A result arrived.` |
| Has none, and leaves a call running | `No news. The wait ended after {seconds} seconds.` |
| Has none, and leaves no call running | `No call is running.` |

Replace `{seconds}` with the number of whole seconds that you held the wait call (left it unanswered), or `0` if you didn't hold it. The wording tells Claude how the wait ended, and the API doesn't check it.